Archived is the final state for an agent in Claude Managed Agents, where agents are the stored, versioned configurations that sessions reference. An agent enters it through this request:

```
POST /v1/agents/{id}/archive
```

No delete operation exists for agents, so archiving is where the lifecycle ends. No unarchive operation exists either, which makes the step irreversible. The agent becomes read-only and new sessions can't reference it. For that reason a production agent should never be archived as routine cleanup, since the mistake would be permanent.